**`pause_turn` as a signal to keep the advisor in `tools`**

`pause_turn` is one of two situations in which a call to the Claude API advisor tool (beta `advisor-tool-2026-03-01`) counts as pending. The second is `tool_use` in the same turn as the advisor call. While the call is pending, any request that lacks the advisor tool returns a 400. The advisor tool is the server-side tool that lets the request's model consult an advisor model, so its definition has to be present in `tools` on the request that continues such a turn.